**A database tool set up for chat, wanted in a coding session**

Priya, a data analyst, connected her warehouse query tool to chat in the Claude Desktop app by adding it as an MCP server (a program that gives Claude extra tools) in `claude_desktop_config.json`. She now wants the same tool while Claude Code edits her scripts, and she is about to retype the entry somewhere else.

She can skip that step. Claude Desktop loads servers from `claude_desktop_config.json` into local Code tab sessions, together with those in `~/.claude.json` and `.mcp.json`.

Where the server runs depends on the session type. In a WSL session, the `claude_desktop_config.json` servers load too, unless that session lacks connectors, and they run on Windows. In an SSH session, most of them start on the remote machine.